A team's first federation setup can be applied once by hand with the Anthropic Terraform provider: a workspace, service account, federation issuer and federation rule on the Claude API. That apply needs organization-level access, which an organization admin obtains at a terminal. The login leaves a profile called `admin` active, so switch back when the work is done:

```
ant auth login --profile admin --scope org:admin
terraform apply
ant profile activate default
```